Extra high, also written xhigh, is one of Claude's effort levels, the settings that control how much thinking Claude applies to a response. It is designed for long-running coding and agentic tasks. Compared with its neighbors, it offers deeper reasoning than High and avoids the full token cost of Max. Extra high is available on Claude Opus 4.7 and newer models.